**Design note: headers for a Compliance API deletion wrapper**

This note covers a small internal wrapper around Delete project document, the endpoint in the Claude API's Compliance API that deletes a project document for compliance purposes. The operation is a permanent hard delete, so the wrapper keeps the request explicit and easy to inspect.

*Request line.* The wrapper issues an HTTP DELETE against `https://api.anthropic.com`, at the path `/v1/compliance/apps/projects/documents/{document_id}`.

*Listed headers.* The endpoint defines two headers. `anthropic-version` is a string. `x-api-key` is also a string, and it is optional.

*Authentication choice.* Anthropic's example request for this endpoint leaves `x-api-key` out. It authenticates with a compliance API key sent as a bearer token, meaning the key follows the word `Bearer` in the `Authorization` header. The wrapper copies that pattern and sends these two headers:

```
anthropic-version: 2026-10-21
Authorization: Bearer $ANTHROPIC_COMPLIANCE_API_KEY
```

In the second line, `$ANTHROPIC_COMPLIANCE_API_KEY` stands for the key's value, which the wrapper reads from the environment variable of that name. The version value `2026-10-21` matches the one in Anthropic's example.

*Logging.* After a 200 response, the wrapper writes the value of `claude_project_document_id` to its log. That string field reports the ID of the project document that was deleted, so the log entry reflects what the API returned rather than what the caller typed.